In a spreadsheet assistant, users switch on plug-ins partway through long chats. Each time, the developer rewrites the request's `tools` list and loses the prompt cache for the conversation so far.

Inline tool definitions solve this. In beta on the Claude API with the `inline-tools-2026-09-15` beta header, a tool can be defined inside a mid-conversation system message, meaning a system message placed partway through the chat. A `tool_addition` block in that message carries the tool's full definition:

```
tool: {"type": "tool_definition", "definition": {...}}
```

The spreadsheet assistant can then add a tool, change a tool's schema, or move a server tool to a newer version without editing `tools`. The prompt cache isn't invalidated. The same header also covers adding and removing tools by reference, so one beta header handles both styles of change.